**Q: We use Claude Haiku 5.5 with thinking switched off and a specific tool forced on every call. Can that request go straight to Claude Sonnet 5.6?**

It can't, since your request hits two of the three biggest changes between `claude-haiku-5-5` and `claude-sonnet-5-6` in the Messages API. Claude Sonnet 5.6 doesn't allow thinking to be disabled, so omit `thinking` or set its type to `"adaptive"`, where the model determines when and how much to think. Forced tool use, a tool choice of `any` or `tool`, returns errors on Claude Sonnet 5.6, which accepts `auto` or `none`.

The third change is that edits to earlier turns return errors, so keep everything before a thinking block unchanged when you send that block back. Expect a higher price per token than on Claude Haiku 5.5.